Kai, a cybersecurity startup building on Claude, reduced zero-day and supply-chain attack response from days or weeks to a few minutes, according to its case study on claude.com. In that response, the platform autonomously identifies all affected assets, generates mitigation steps, and launches threat hunting. The case study also reports that when threat intelligence identified a new supply chain attack, Kai delivered a remediation solution within minutes.